**When I add a new behavioral rule to an agent in commerce-agents, how do I decide where to write it?**

Frequency decides it. The first design rule in the CLAUDE.md of anthropics/commerce-agents reads: "One model owns the conversation; a rule goes in a tool description, the prompt, or a skill by how often it applies." That leaves three possible homes for a rule, namely a tool description, the prompt or a skill, and the choice among them depends on how often the rule comes into play. The same rule fixes who holds the conversation, which is a single model. One follow-up step applies to all three homes: under the repository's conventions, changing prompt text, a tool description or a skill re-derives `system.md`.